Agent versions in Claude Managed Agents are produced by updates. Calling `POST /v1/agents/{id}` with a change creates a new version of the same agent, which is why a config change needs no new agent. A session can pin one version for reproducibility, or use the string shorthand to get the latest:

```
agent: {type: "agent", id, version}   pinned to one version
agent: "agent_abc123"                 latest version
```

One exception applies to agents synced from a version-controlled file with `ant apply`: edit the file and re-run, because an update made outside the files makes the next `ant apply` refuse to run.